**`gcp-secretmanager:` material for the self-hosted Agent Proxy**

`gcp-secretmanager:projects/<project>/secrets/<secret>/versions/<version>` is the `material` value that points a secrets file entry at Google Cloud Secret Manager. The version is a number or an alias such as `latest`. Claude Code's self-hosted Agent Proxy doesn't start when the value omits the version. It needs outbound 443 to `secretmanager.googleapis.com`, which works through Private Google Access.

```yaml
example-api-token:
  material: gcp-secretmanager:projects/<project>/secrets/<secret>/versions/latest
  allowed_hosts: [api.example.com]
```